Beta status applies everywhere that workflow runs, the executions of agent-written multi-agent programs in Claude Managed Agents, are offered. That holds on Claude Models on Google Cloud (Anthropic managed), on Claude Platform on AWS, and on the Claude API, which together make up the supported platforms. The beta header that goes with this feature has the value `managed-agents-2026-04-01`.